**Q: I'm an MCP Maintainer thinking about nominating myself as release manager, but I'm not a Core Maintainer. Would I get the permissions to do the work? Would I even be in the meetings?**

Yes to both. SEP-3398, the release cycle proposal for the Model Context Protocol (MCP) that was accepted on 2026-10-14, has the Core Maintainers grant release managers the access their duties call for. That includes repositories, release tooling, the SEP review queue and communication channels. Core Maintainers also invite release managers to all of their meetings. This covers both managers of a release, so the secondary receives access and meeting invitations along with the primary.